**Q: So here's my worry. Our old code has real bugs, including a crash or two. If the agents notice one during a port with the Claude Code Migration Kit, are they supposed to fix it?**

No, they reproduce it. The BUG rule in the kit's rulebook template, `templates/RULEBOOK.md`, covers cases where the original behavior is itself defective, such as malformed output or a crash. The port copies the defect bug-for-bug and marks the site `BUG(port):` with a repro.

The reason is Step 6 of the kit's process, behavior matching, which asserts the defective output. Fixes ship only in a flagged post-parity change, meaning one made after the port matches the original. As the template puts it, "The port's job is fidelity; improvement is a separate, reviewable commit."